**Anthropic's storage check for EFS on Google Cloud**

The storage check is Anthropic's verification of each bucket and key that a platform saves through the data controls API for Enterprise Frontier Safeguards (EFS, beta). It usually takes about half an hour. To follow it, retrieve the settings for the project that calls Claude until every item has the status `active`. If a check fails, the response names what is wrong, and the platform corrects it and saves the settings again. In the Python SDK (beta method):

```python
controls = client.beta.organization.providers.google.projects.data_controls.retrieve(
    "123456789012"
)
print(controls)
```